To see what an agent viewed, created or edited in its `/memories` directory, inspect the content blocks of the assistant messages in the Claude API conversation. A line such as `[memory view] /memories` can be built from two fields of a block's `input`: `command` (for example `view`, `create` or `str_replace`) and `path`. In Python, with `block` as one content block dictionary:

```python
if block.get("type") == "tool_use" and block.get("name") == "memory":
    inp = block.get("input", {})
    print(f"[memory {inp.get('command', '?')}] {inp.get('path', '')}")
```

The blocks that pass this test are the memory tool's calls, identified by type `tool_use` and name `"memory"`.